Telling apart a student with a prerequisite gap from one with an on-grade confusion requires wrong answer choices of both kinds, so a formative math check includes one of each. The routing from responses to instruction never sends two rows the same way, and each next step is concrete enough to name a task type, sub-skill, or representation. Claude builds to these conditions because they appear in the cross-cutting checklist of k12-check-for-understanding, a skill in Anthropic's k12-teacher-skills repository.